# The nearest and the farthest starting points for Claude Opus 5.6

Comparing Claude Opus 5.5 with Claude Opus 4.1 shows how much the starting model shapes a Messages API migration to Claude Opus 5.6.

**Groundwork for both.** Confirm that your platform offers the model. Then change the model ID to `claude-opus-5-6` and update any SDK, framework, or gateway that has to recognize it. Amazon Bedrock users check their endpoint and regional prefix, and Microsoft Foundry users create a deployment hosted on Anthropic. If you have zero data retention (ZDR) or use a cloud platform, meet the model's data retention requirement, whatever your starting model.

**From Claude Opus 5.5.** This migration has no step for removing a thinking type, replacing forced tool use, or setting effort explicitly. Its steps include these:

- On Amazon Bedrock, replace the `computer_20251124` tool with the computer use toolset.
- Check requests that ask for fast mode.
- Hold each batch request to 128,000 output tokens.

**From Claude Opus 4.1.** The request itself changes substantially, and Claude Opus 4.5 code needs the same edits:

- Delete prefilled assistant turns, sampling parameters, and the `disabled` thinking type.
- Use an effort level where a thinking budget was set.
- Change forced tool use to `auto`.
- Move computer use to the toolset and update the agent loop.
- Replace `output_format` with `output_config.format` (Ruby: `output_config.format_`; Java and PHP: `outputConfig.format`; C# and Go: `OutputConfig.Format`).

Claude Opus 4.1 adds two steps that no other starting model has. Its code must handle the `model_context_window_exceeded` stop reason, and it must update the text editor tool if it uses an earlier version.

Neither list is complete. Both starting models also have steps for conversation history, schemas, MCP servers, and refusals.